**We just made a new Slack channel for a big account, and I honestly have no idea whether Salesforce is hooked up to it for Claude Tag. How do I find out, and who fixes it if it isn't?**

Ask Claude in that channel. Posting the following message is how you check which connections a channel has in Claude Tag:

```text
@Claude what can you access from this channel?
```

For account and deal questions, you are looking for a Go-to-market connection, the category that includes Salesforce, HubSpot and Gong, since pulling those records requires it. When the channel lacks a connection you need, an admin can add it, so send the request to your admin before pasting deal-state prompts.